**We're moving our agent from a `cloud` environment to a self-hosted sandbox. Will the same languages and tools be waiting for it there?**

Only if your worker supplies them. In Claude Managed Agents (beta), the pre-installed toolset belongs to `cloud` environments. Those cloud sandboxes are isolated Linux containers that run on Anthropic-managed infrastructure, and they arrive with programming languages, databases and utilities already in place, so the agent can start using them with no installation steps.

A self-hosted sandbox runs on your own infrastructure and contains whatever your worker provides. None of the cloud sandbox specifications carry over. Before you migrate, list the tools that your agent has been calling in the cloud sandbox and make sure that your worker offers each of them.